**A partner channel and a spun-off channel share one limit**

Picture two Slack channels: one shared with a partner company, the other started from a parent channel, which Claude Tag calls a code channel. Neither can have Claude begin a threaded session for each top-level message. A channel shared across workspaces is excluded as well. Even an ordinary channel might lack the option, since an organization may not have it available in the first place. The unavailable option is the `thread` value of `reply_mode` in the beta Claude Tag API, which only Claude Enterprise organizations can use.